Twenty decline reasons pulled from the logs are the sample used to tell apart three situations: card issuers declining payments, the gateway returning errors, and the shop's own risk checks rejecting transactions. Each of these counts as a separate incident. The instruction appears as the last of four first checks, titled "Read declines honestly", in the card-declines reference that Anthropic's oncall-kit repository supplies as a fictional example.